A finance analyst named Goran is trying the example calculator from the Claude Cookbook "Tool evaluation" recipe (September 2025, Python). He writes powers the way he does in spreadsheets, with a caret, and the expression fails.

That `calculator` tool requires Python-style `**` for exponentiation in its `expression` parameter, and `^` produced an error in the sample report's tasks. The growth term of the mortgage formula is written in this form, with numbers in place of the letters:

```python
(1 + 0.045/12)**360
```

The agents made the same slip as Goran. In the recipe, whose code sets the model to `claude-sonnet-4-6`, the mortgage and quadratic Summaries both recorded an attempt with `^`, an error, and a retry with `**` that succeeded. The Feedback asked for documentation of the exponentiation syntax so that this trial and error could be avoided.